A driving-theory study site generates its practice question bank as one big structured file. Because the output is so long, the developer asks Claude Opus 4.6 for it in slices and glues them together, then hunts for repeated questions at the seams. Nobody waits on the result, since the job runs while the team is away.

A change on March 30, 2026 fits this case. The Message Batches API raised its cap on `max_tokens`, the request setting that limits output length, to 300k. The raise was meant for longer single-turn outputs such as long-form content, structured data and large code generation tasks. Three conditions applied: the request went through the Message Batches API, the model was Claude Opus 4.6 or Claude Sonnet 4.6, and the request included the `output-300k-2026-03-24` beta header. A question bank that fits within 300k tokens could then come back in a single turn.